Middleware is the Anthropic Ruby SDK's route to the request ID of a successful Claude API call. The same middleware reads other response headers, `anthropic-workspace-id` among them. Ruby is alone in this: every other Anthropic SDK offers a raw-response accessor, such as Python's `with_raw_response`, for reading headers. When the API returns an error response, Ruby code reads the ID from `request_id` on the SDK error.